Some supplier dossiers in a procurement tool have findings but no conclusion. Claude wrote them in an overnight Message Batch with web search, and the importer saved whatever came back marked successful.

The importer should read the stop reason. In the Message Batches API, `pause_turn` means that the turn did not complete. This Python loop finds such results:

```python
for result in client.messages.batches.results(MESSAGE_BATCH_ID):
    outcome = result.result
    if outcome.type == "succeeded" and outcome.message.stop_reason == "pause_turn":
        print(f"Unfinished: {result.custom_id}")
```

To finish one, submit the paused assistant content in a follow-up request, exactly as the `pause_turn` continuation pattern shows. That request can be another batch or a synchronous Messages call.

Requests that enabled Resumable Messages, a beta feature, follow another route. The turn is continued in a later batch, and its resumption token is sent along with the paused content. This should happen promptly, because the token can expire soon after the batch ends.